**Q: With `?` returning early on errors, how does the Rust MCP client avoid skipping its shutdown step?**

It holds errors until cleanup has finished. In the Rust version of the Model Context Protocol (MCP) "Build an MCP client" tutorial, `main` wraps connecting and chatting in an async block and stores the outcome. A `?` inside that block ends only the block. Next comes `client.cleanup()`, which stops the MCP session and the server child process, and only afterwards are errors propagated:

```rust
let result = async {
    client.connect_to_server(&server_args).await?;
    // (check for ANTHROPIC_API_KEY omitted here)
    client.chat_loop().await
}
.await;

let cleanup_result = client.cleanup().await;

result?;
cleanup_result?;

Ok(())
```

A failed connection or an error that ends the chat loop therefore still passes through cleanup before the program exits.